**`medium` effort: same default, different thinking**

`medium` is the default effort level on both Claude Opus 5.6 and Claude Opus 5.5, one of five levels that the two models share. Shared names don't imply equal behavior, since a given level corresponds to a different amount of thinking depending on the model. The recommended approach on Claude Opus 5.6 is to begin with `medium`, then compare several levels using tasks from your own application. No API error flags this difference.